**Flaky job: sometimes three output files, sometimes two. Same task. Why?**

Our collector lists a Claude Managed Agents session's files the instant the status flips to `idle`, and now and then one is missing.

**Answer:** Timing is a likely cause. In Managed Agents (beta), output files appear in the Files API list shortly after the agent finishes writing them, which is sometimes a few seconds after the session goes idle. An idle session therefore doesn't guarantee a complete list.

Have the collector compare the list with the files it expects, and repeat the list call after a short delay when one is absent. Anything that is already listed can be downloaded straight away, because a file's upload is complete once it appears in the list.